In the `testdino-audit` skill, fetching the audit context is a read-only call to the TestDino MCP server. With the current tools, Claude calls `get_audit_report` with this parameter:

```text
action: "context"
```

With the legacy tool, Claude calls `test_audit` with the following parameter and no `score`:

```text
action: "analyze"
```

The skill tells Claude not to write findings, a score or headings before this context returns.